**Q: We have some very long agent threads in Claude Managed Agents on Amazon Bedrock. Can I set the page size to 5000 so that I get all the events in one call?**

You can't go that high. On the beta List Session Thread Events endpoint (`GET /anthropic/v1/sessions/{session_id}/threads/{thread_id}/events`), the page size is controlled by the optional `limit` query parameter, an int32 that is capped at 1000. The default is 1000 as well, so omitting `limit` already gives you the largest page available. The parameter is useful when you want smaller pages, for instance `?limit=100`. For a thread with more events than fit on one page, take the `next_page` cursor from the response and pass it as the `page` query parameter on the following request.